Items for credit and risk review can be flagged by an agent that follows developments in sectors and issuers and pulls together news, filings, and broker research into a synthesis. Anthropic has shipped a template for exactly this role under the name Market researcher. It is one of five research and client coverage templates among the ten pre-built agent reference architectures Anthropic provides for financial services work with Claude.